# How to write a document-modification Skill with branches and validation

This how-to builds the instructions for an Agent Skill, the `SKILL.md` content that Claude follows, for `.docx` files. The Skill has to handle both new documents and changes to existing ones.

**1. Start with the decision point.** The conditional workflow pattern has Claude determine the type of task first and then follow the workflow named for it.

```markdown
## Document modification workflow

1. Determine the modification type:

   **Creating new content?** → Follow "Creation workflow" below
   **Editing existing content?** → Follow "Editing workflow" below

2. Creation workflow:
   - Use docx-js library
   - Build document from scratch
   - Export to .docx format

3. Editing workflow:
   - Unpack existing document
   - Modify XML directly
   - Validate after each change
   - Repack when complete
```

**2. Spell out the validation on the editing branch.** When the Skill bundles a validation script, turn "validate after each change" into a feedback loop. The script runs right after the edit, and the rebuild waits until it passes.

```markdown
## Document editing process

1. Make your edits to `word/document.xml`
2. **Validate immediately**: `python ooxml/scripts/validate.py unpacked_dir/`
3. If validation fails:
   - Review the error message carefully
   - Fix the issues in the XML
   - Run validation again
4. **Only proceed when validation passes**
5. Rebuild: `python ooxml/scripts/pack.py unpacked_dir/ output.docx`
6. Test the output document
```

Steps 2 through 4 are the usual cycle of running a validator, fixing errors and repeating. XML mistakes surface early, before the document is packed.

**3. Split the workflows if they grow.** Should the branches become large or complicated, with many steps, consider giving each its own file. `SKILL.md` then tells Claude to read the appropriate file for the current task.